**Zoom default on `computer_toolset_20260801`**

The `zoom` member of `computer_toolset_20260801`, Claude's computer use toolset, lets Claude inspect a screen region at full resolution and is enabled by default. The earlier `enable_zoom` option had the opposite default, `false`. If your environment doesn't implement zoom, turn it off through the `configs` object to keep the previous behavior:

```json
{
  "type": "computer_toolset_20260801",
  "configs": {
    "zoom": { "enabled": false }
  }
}
```

Otherwise, implement zoom and omit `configs` entirely to accept the default.